The **Delivery** column on the Claude Console's OpenTelemetry settings page reports whether spans are reaching a destination, the OTLP endpoint you configured. To test it, send a Messages API request or start a Managed Agents session in a workspace that the destination covers. The column should show **Healthy**, which can take about a minute. If it shows **Failing**, hover over it to read the last error. In your observability platform, filter on `service.name` = `claude-platform` to locate the spans.